**Q: Did Brex just go with Claude from day one without looking at other models?**

No. According to Anthropic's customer case study, Brex explored various AI models beginning in 2023 and chose Claude after that exploration. The study gives two reasons for the choice. One was Claude's technical capabilities. The other was Anthropic's approach to model development and security. Brex, a financial platform that combines global corporate cards, spend management, banking and travel, went on to deploy Claude in Amazon Bedrock and to integrate it into its core product offerings.